Every Friday evening, a game studio starts an agent that works through a backlog of localization files with nobody watching. On Saturday morning the developer finds that the work went no further after six hours. The studio runs Managed Agents sessions on Claude Platform on AWS, the Anthropic-operated access to Claude through AWS.

This is one of three ways Managed Agents differs on that platform from the first-party API. A session can run autonomously, meaning with no user events, for at most 6 hours. At that point it needs reauthentication.

To continue, send the session any user-role event. The kind of content doesn't matter, so a short message such as "continue with the remaining files" is enough. For weekend-long jobs, the studio's scheduler should be ready to send a user-role event when a session reaches the 6-hour limit, so that the work doesn't wait until Monday.